It is late, and Deshawn is on call for a ticketing company's data jobs. One pipeline has failed. He is already in a terminal and would like to see which pipelines exist, find out what broke, check how the job connects to its database, and start it again without leaving that window.

The Data Engineering plugin from the Claude plugin marketplace includes an integrated command-line tool called `af` for this kind of work. The `af` CLI interacts with Apache Airflow instances from the terminal and handles four tasks: listing DAGs (Airflow's pipelines), triggering runs, diagnosing failures and managing connections. Deshawn can list the DAGs to find the right one, diagnose the failure, manage the connection if that turns out to be the cause, and trigger a new run. He can also put the question to the plugin in words: "Why did my ETL pipeline fail last night?"